Amara wrote a plugin and submitted it to a marketplace that pins each entry to an exact commit. Her entry was flagged anyway, and she asked why, since the commit can't change.

The flag came from the static pin check in the scan-plugins action (anthropics/claude-plugins-community). It flags an MCP server whose `command` is a package-manager runner, meaning `npx`, `bunx`, `uvx` or `pipx`, combined with a floating spec. A spec floats when it is a dist-tag like `@latest`, a version range, or a bare unversioned name that isn't locally vendored. A bare package name under a symlinked `node_modules` also counts as floating. Such a server launches code resolved from the package registry at session start, and the entry's pinned source SHA does not fix that code. Amara's server ran `npx` with `@latest`, so the commit pin did not cover what it launched.